A sewing machine manufacturer runs its support backend in Java, while a data analyst prototypes prompts in Python. They need to agree on where the customer's words go in the prompt that is sent to the Claude API.

In Anthropic's ticket routing example, the ticket text is a template variable set between `<request>` tags. The Python version receives it as the `ticket_contents` argument of `classify_support_request` and inserts it with an f-string (shortened here):

```python
def classify_support_request(ticket_contents):
    classification_prompt = f"""You will be acting as a customer support ticket classification system.

Here is the customer support request you need to classify:

<request>{ticket_contents}</request>
"""
```

The variable's name follows the language. The Java version calls it `ticketContents`, as do TypeScript, C# and Go, and PHP uses `$ticketContents`. In each case the value lands inside the `<request>` tags, so the analyst's layout carries over to the Java service.